**What component actually enforces Claude Tag domain entries, and is there a setup where it gets skipped?**

Agent Proxy does the enforcing. It is Claude Tag's network layer: when Claude runs something like `curl` against `status.example.com`, the request passes through it, a matching allow entry lets the request through, and a matching block entry refuses it. Domain entries, the per-host rules in a Claude Tag Bundle, depend on Agent Proxy to take effect.

The setup to watch is a self-hosted environment, where "environment" means the sandbox that Claude works in. A self-hosted one might bypass Agent Proxy, so don't assume that your entries govern its traffic. The Claude Tag API for managing entries is in beta and limited to Claude Enterprise organizations.